Yuki's build tool generates Claude Code agents and skills for each service in a large monorepo, and it forms every name by joining the full folder path with a description. After an update, one deeply nested agent is refused, and one skill no longer carries the name she generated.

Name length explains both symptoms. Claude Code 2.1.292 (October 6, 2026) changed agent names to allow at most 256 characters. The handling differed by case: a longer agent name is rejected, while a skill's or a plugin file's `name` longer than that is ignored. Yuki changes her generator to keep each agent name and each `name` value at 256 characters or fewer, and moves the long descriptive text out of the name. She also checks her plugin files, since an overlong `name` there is ignored in the same way.